An agency builds Claude-powered chatbots for several restaurant chains and juggles many credentials. An engineer suspects that one bot was deployed with the wrong one, and the hand-kept spreadsheet mapping credentials to projects is out of date.

The Claude API reports the answer in its response headers. `anthropic-organization-id` gives the ID of the organization that owns the credential used for the request. `anthropic-workspace-id` gives the ID of the workspace that the credential resolved to:

```
anthropic-workspace-id: wrkspc_01AbCdEfGhJkLmNpQrStUvWx
```

She can make one call from the suspect bot, read both headers, and compare them with the values she expects. The workspace header is returned even when the request lands in the organization's default workspace, so her check needs no special case for a default workspace omitting it.